For a community choir's printed programme, a volunteer wants the dedication centered, pulled in from both sides, and set apart from the text above and below it. She is producing the Word file with JavaScript.

Those are layout settings, and in the `docx` library they belong to the `Paragraph`, while the words themselves go in its `children` as text runs. The docx-js.md tutorial from the Resume Generator demo in Anthropic's claude-agent-sdk-demos repository shows three such options: `alignment` positions the text, `spacing` adds room `before` and `after` the paragraph, and `indent` moves in the `left` and `right` edges.

```javascript
new Paragraph({
  alignment: AlignmentType.CENTER,
  spacing: { before: 200, after: 200 },
  indent: { left: 720, right: 720 },
  children: [
    new TextRun({ text: "Italic", italics: true })
  ]
})
```

She swaps in the dedication's wording and keeps the layout values.